Collecting 23,000 activities from the Compliance API on Claude Platform takes at least five requests, because one page holds 5,000 activities at most. Changing from time-window queries to a stored cursor does not lift that cap, as both Activity Feed consumption patterns share it. The page size is set by the `limit` query parameter, and its maximum is sent in cURL as:

```bash
--data-urlencode "limit=5000"
```